**The `/versions` route under a skill**

`/v1/skills/{skill_id}/versions` is where the Claude Skills API manages a skill's versions, since skills are versioned. Sending `POST` to it is CreateVersion, which creates a new version of that skill. Sending `GET` is ListVersions, which lists the versions the skill has. Both work without a beta header because the Skills API is out of beta.

```http
POST /v1/skills/{skill_id}/versions   CreateVersion
GET  /v1/skills/{skill_id}/versions   ListVersions
```